When someone on a Claude Team or Enterprise plan needs both Claude and the Claude Code coding agent across the entire development lifecycle, an admin can give that person a premium seat. The other option is a standard seat. Anthropic's announcement of August 20, 2025 says admins have full flexibility in this choice and can base it on individual user requirements and organizational roles.